`<AWS_ACCOUNT_ID>` and `<ORGANIZATION_UUID>` are the two placeholders in the `key-policy.json` template for Claude customer-managed encryption keys (CMEK) on AWS KMS. They appear in these lines:

```json
"AWS": "arn:aws:iam::<AWS_ACCOUNT_ID>:root"
```

```json
"kms:EncryptionContext:anthropic:org_uuid": ["<ORGANIZATION_UUID>"]
```

The first takes the customer's AWS account ID. The second takes the Anthropic organization ID without its `org_` prefix, copied from platform.claude.com/settings/organization in the Claude Console or from **Organization and access** under **Organization settings** in claude.ai.